**Lowering reminder frequency when Claude Sonnet 5.5 grows suspicious**

If Claude Sonnet 5.5 responds to your harness's occasional reminder as though it were injected content, reduce how often the reminder goes out. What these cases share is text arriving directly behind tool results. A harness that adds context or instructions on each step produces that pattern constantly, and a product that accepts user messages in the middle of a multistep turn produces it as well. A one-turn reminder appears much more rarely. The reaction itself, legitimate text taken for an attack, is the prompt-injection misread.